The `x-should-retry: false` response header tells a Compliance API client not to repeat a failed Delete project call on a project in the new projects experience (Claude Enterprise organizations only). It is the first of the ordered retry rules for results other than 200, and the first matching rule wins. The header therefore outranks the rules for 5xx and 429 responses, which would otherwise lead to a retry.

```
x-should-retry: false
```